Hiroshi maintains desktop software for a firm that sells classroom equipment. The product ships on Windows and macOS, and he has already created a Zoom app for it. Now he needs the actual library files to build against.

According to the Marketplace reference in the Zoom plugin, a partner-built Claude plugin in Anthropic's knowledge-work-plugins repository, a Zoom SDK (software development kit) package is obtained in three steps inside the Zoom App Marketplace:

1. Go to the app's **Download** section.
2. Select a platform: iOS, Android, Windows, macOS or Linux.
3. Download the SDK package.

Hiroshi must be signed in, because the Meeting SDK and Video SDK are not on public package managers, apart from the Web SDKs on npm. Both of his platforms are on the list, so he selects Windows for one build and macOS for the other.